**Q: We just set up our org in TRES Finance and haven't picked a costing method yet. I figured we could run the cost basis calculation now and decide on the method later. Will that work?**

A: It won't. In TRES Finance, an organization must have a cost basis strategy, such as FIFO or LIFO, defined before any cost basis calculation can run. The tres-cost-basis skill in the TRES Finance plugin for Claude Code treats this as a prerequisite gate. Claude is told to run the check automatically whenever the user wants to calculate cost basis, and also when the user first asks for help with cost basis. The stated purpose of the gate is that no calculation runs without an explicit strategy choice.